**Would a broken tool parameter disappear with default buffering?**

It would not. If the model emits a malformed parameter while the Claude API is buffering tool input, as it does by default on streamed requests, the client receives that broken parameter packaged as one string value. The defect exists in either mode, and what differs is where it has to be dealt with. Handling lands on the client when the tool sets `eager_input_streaming: true`, the flag that sends fragments unbuffered.